**Worked example: adding a colleague with the iMessage plugin for Claude Code**

Consider a developer who has just installed the iMessage plugin, which bridges Claude Code to iMessage on macOS. She first opens macOS System Settings and grants her terminal Full Disk Access. Next she runs the guided setup:

```
/imessage:configure
```

With configuration finished, she sends an iMessage to herself, which is how a chat with Claude begins.

Later she wants a colleague to be able to message the assistant too. The plugin's built-in access control gives her three approaches to the question of who gets through: limiting access to self-chat only, approving people through code-based pairing, or allowlisting particular contacts by phone number or Apple ID. Since she knows the colleague's number, she picks the allowlist.

The change has to be made at her terminal. Had the colleague, or anyone else, sent an iMessage asking to be added, that message could not have altered the access settings, because the plugin accepts access control changes only through direct terminal invocation and never from incoming messages. The plugin's listing says this restriction prevents prompt-injection attacks, in which instructions hidden in incoming text try to steer the assistant. So she types the command herself, shown here with an example number:

```
/imessage:access allow +15551234567
```